Email and calendar are the first two tools to connect when setting up the proactive agent Claude Duet, which is in research preview. Work apps come next; Google Drive, HubSpot, QuickBooks and Docusign are examples. Apps that were connected in Claude earlier are already usable by Claude Duet, so the effort goes to the ones it doesn't have yet. A person who wants to review or change that access does so in their Claude settings.